# Two callers in one OAuth flow

An OAuth flow for an MCP server behind an MCP tunnel involves two distinct callers. The user's browser requests `/authorize`. Anthropic's back end requests `/token`, `/register` and the discovery endpoints. MCP tunnels on Claude Platform are in research preview, with access requested at https://claude.com/form/mcp-tunnels; Claude Enterprise has its own, separately documented MCP tunnels.

The distinction matters when the authorization server restricts callers by source IP. If the allowlist blocks Anthropic's back end from those endpoints, the flow fails. An operator can respond in either of two ways: add Anthropic's egress ranges to the allowlist, or carry the backend-to-backend calls through the tunnel.

The second option is called a split-endpoint setup because the authorization server is advertised under two hostnames. The split is declared in the document served at `/.well-known/oauth-authorization-server`:

```json
{
  "issuer": "https://auth.<tunnel-domain>",
  "authorization_endpoint": "https://<your-allowlisted-host>/authorize",
  "token_endpoint": "https://auth.<tunnel-domain>/token",
  "registration_endpoint": "https://auth.<tunnel-domain>/register",
  "code_challenge_methods_supported": ["S256"]
}
```

Of the four URLs here, one is public: `authorization_endpoint`. It keeps the existing hostname, which the allowlist already includes, and it serves the browser. The `issuer`, `token_endpoint` and `registration_endpoint` values all use `auth.<tunnel-domain>`, where `<tunnel-domain>` is the domain assigned to the tunnel and `auth` is a proxy route leading to the authorization server. Anthropic's back end therefore reaches `/token`, `/register` and the discovery documents by way of the tunnel. The remaining field, `code_challenge_methods_supported`, lists `S256`.

This document is one of three changes. The setup also needs the `auth` route on the proxy and an MCP server that names the tunnel hostname as its authorization server.